An integration test for a birdwatching log keeps timing out. The tester logs in with a Claude account, removes the app from that account, and the script waits for Anthropic to call the app's server. No call ever arrives.

The test is waiting for something Sign in with Claude (a beta service whose behavior can change) doesn't do. A sign-in connection, the lasting link created when a user approves offline access, ends without Anthropic notifying the app. The app learns about it at its next token refresh, which returns `invalid_grant`.

So the test should unlink, then trigger a refresh, then check how the app handles `invalid_grant`: the user is treated as signed out and sent to sign in again with offline access. Because the refresh token stops working at once when the connection ends, the script needs no delay before that refresh.